Minutes after an administrator tidies up old certificates, every Claude request to a construction firm's scheduling tool starts failing, even though only one server was retired.

This matches what happens in a Claude Enterprise MCP tunnel when a certificate authority (CA) is revoked while an install still uses it: requests on that install fail immediately. They keep failing until an Owner adds the CA again or you replace it.

To prevent this when removing an install, work from the CA fingerprints recorded before the removal. Leave each CA recorded for a remaining install or added host; an added Docker Compose host uses its first host's CA. Also leave any new CA that one of them still has to move to. Give the Owner only the departing install's other fingerprints, which the Owner matches and revokes under **Certificates**.